In her first week on a team that adapted an agent demo, a junior developer is asked to allow one more shell command, push a branch, comment on an issue and fetch a secret. She wants to know where each change belongs. The onboarding guide of Anthropic's archived Long-Horizon Coding Agent Demo (riv2025-long-horizon-coding-agent-demo, built for AWS re:Invent 2025) names a shared utility for each job.

New commands are added to `ALLOWED_BASH_COMMANDS` in `src/config.py`, the canonical allowlist. Git operations always use `GitManager` in `src/git_manager.py`, not raw subprocess calls. All GitHub API calls go through `GitHubIssueManager` in `src/github_integration.py`. Every Secrets Manager fetch uses `get_secret()` in `bedrock_entrypoint.py`. Since she is widening the allowlist, the README's warning applies: review the agent's command allowlist against your own threat model before deploying to any account with real workloads or data.